Account binding applies to the thinking blocks that Claude Fable 5.2 and Claude Mythos 5.2 produce. A thinking block, which holds the model's reasoning, works in the account that produced it and in accounts linked to that one, and nowhere else. If some other account includes the block in a request, the API drops it before the model receives it. The request itself still succeeds.